**Q: Does the validate-data skill in Anthropic's Data Analyst plugin recompute every single number in my analysis? That's how I pictured it.**

A: Not every number. The skill tells Claude to spot-check calculations, and to do so where possible. It lists five checks: recalculate a few key numbers independently, verify that subtotals sum to totals, check that percentages sum to 100% (or close to it) where that is expected, confirm that YoY/MoM (year-over-year and month-over-month) comparisons use the correct base periods, and validate that filters are applied consistently across all metrics. The same step also calls for result sanity-checking techniques, namely magnitude checks, cross-validation and red-flag detection.